What a Terraform configuration declares determines how it must authenticate to the Claude API. Agents, environments, vaults and memory stores are Managed Agents resources, so the credential behind them has to act in a single workspace. Workspaces, service accounts and federation rules are organization resources and call for an organization-level credential, such as one carrying the `org:admin` scope. This division applies to Anthropic's beta provider, `anthropics/anthropic`, when it runs against the Claude API.